**Do you need to be technical to get anything out of Vanta's Claude integration? I assumed it was an engineers-only thing.**

Vanta says otherwise. Its listing in Anthropic's Powered by Claude directory states that the integration makes trust management "faster, more transparent, and accessible to both technical and non-technical stakeholders." Vanta connects to Claude through the Model Context Protocol to offer a natural language interface for compliance data. With it, according to the listing, users can query audits, controls and evidence directly, automate reporting, and accelerate audits. The benefits described are Vanta's own account of the integration.